`ssh.exe`, the OpenSSH client on a Windows device, needs outbound permission in firewalls and endpoint security software before it can carry Claude Desktop's SSH remote sessions. Allow it outbound in every place where Claude Desktop itself is allowed. When `ssh.exe` launches but has no network access, its connections fail or time out. Claude Desktop's built-in SSH client doesn't step in as a fallback, and the resulting error blames the network or the host without pointing to `ssh.exe`.